Closed pull requests, drafts, trivial changes such as trivial automated PRs, and pull requests that already have a review are all passed over without a new review. A further case produces nothing to report: the review agents run, but none of their findings scores 80 or more out of 100 for confidence. Both kinds of skipping are automatic behavior of `/code-review`, the command supplied by Anthropic's Code Review Plugin.